Proof that the new connect token works has to come before the original client goes away on a Docker Compose host of a Claude Enterprise MCP tunnel. This command checks the logs of the second client (`NEW`) and removes the first (`OLD`) only on success:

```bash
sleep 5; docker logs "${NEW:?}" 2>&1 | grep "at capacity" ||
  { docker logs "$NEW" 2>&1 | grep "relay authenticated" && docker stop "$OLD" && docker rm "$OLD"; }
```

Silence earns one retry. Two silent runs, or an `at capacity` line, mean that the second client must be taken down. The line that lets you continue is `relay authenticated`.